# Request Review: From One Task to a Responsibility in Claude Duet

A consultant wrote this message to Claude Duet, the proactive agent in research preview:

> "Pull together a brief on this company before my 2 pm meeting."

**Scope.** The request covers one meeting. Claude Duet can keep an eye on work while you are away, so consider giving it the whole responsibility: "Make sure I never walk into a meeting unprepared. The evening before, compile a one-page brief across our emails, shared docs, and past notes." Email suits the same shift. "Draft replies to the emails that are waiting on me" becomes "Don't let anyone wait more than two days for a reply from me. Draft the replies and bring them to me to send."

**Connections.** Claude Duet can use the apps already connected in Claude. Connect email and calendar first, then work apps such as Google Drive, HubSpot, QuickBooks or Docusign. Access is managed in Claude settings.

**Steering.** Naming apps is optional, since Claude Duet works out which ones to use and how much effort a job takes. If you want something specific, add a line saying where to look and which apps to use, what kind of result you want back, or what schedule to follow. The revised request names the places to look, the one-page format and the timing.

**Output and cost.** Bigger results, such as a research brief, financial model, slide deck or dashboard, arrive as files you can review and edit. Larger tasks need more model turns and background work, and they use more of your plan's limits than a quick request.

**Caution.** Claude Duet is built to check before important actions like sending an email, but it won't always ask first, for example when running a task you scheduled.